**A planning conversation about Claude Fable 5.2 in a macOS app**

Two engineers are choosing a model for a macOS writing app that calls the Claude API from the device with App Attest, through the beta Claude for Foundation Models Swift package (OS 27 betas required). Their organization has legacy zero data retention, known as Legacy ZDR.

**Omar:** Our backend already calls Claude Fable 5.2 with a Developer API key under Legacy ZDR. The app should be able to do the same.

**Lena:** It won't as things stand. Claude Fable 5.2 is a Covered Model, like Claude Opus 5.6, and those require 30-day data retention. With Legacy ZDR, the app's requests come back as a 400 error regardless of what our Developer API keys can do.

**Omar:** What unblocks it?

**Lena:** Enabling 30-day retention for the workspace the app belongs to. Look at which keys live there first, because the setting covers that workspace's Developer API key requests too.

**Omar:** And what does Anthropic keep once the app calls it?

**Lena:** The response and the request, including the earlier messages the request contains. We declare that in two places: our App Store privacy details and our privacy policy.

**Omar:** We also have special model access through the Cyber Verification Program. Could the app use a Claude Mythos model?

**Lena:** No. Anyone can install the app, so App Attest apps get neither special-access models nor relaxed safeguards, whatever the organization holds through that program or a similar one. We can pick from any Claude model that's available to all customers.